"Are we still on track to retire?" is the question that Luis expects from a couple in their late fifties, and he hopes his prep doc will carry odds he can quote. The `/pre-meeting` skill in Anthropic's Claude for Financial Advisors plugin never computes or invents a plan probability, a funded status or a Monte Carlo (simulation) result, so no such number originates with Claude.

What the doc can hold is the output of MoneyGuide, the planning platform from which the skill pulls the household's plan snapshot. MoneyGuide's own net worth, probability of success and goals go under Planning Opportunities as color, meaning background for the conversation. They are quoted exactly as they came back and never become a plan section of their own. Any probability that Luis finds there is MoneyGuide's figure.